Checking which account is signed in to QuickDesign from a terminal, and when its token expires, takes one command that also sends a live ping: `quickdesign whoami`. To remove the saved token, a user runs `quickdesign logout`. Viewing or adjusting the tool's config file goes through `quickdesign auth config show|get|set|path`. A developer working against a local server, for instance, can redirect the tool like this:

```bash
quickdesign auth config set baseUrl http://localhost:3001
```

These commands are part of the `auth` group in the QuickDesign CLI, the npm package `@quickdesign/cli`.